A permission policy governs tool calls in Claude Managed Agents, one call at a time. It covers three kinds of tools: the agent's built-in tools, its MCP tools and its custom tools. For each call, the policy leads to one of three treatments. The call is allowed, or it waits until you approve it, or the server checks it.